A release engineer named Tomás noticed that a pull request showed a policy warning about a new plugin entry, yet the check was green and the change could be merged. He wondered whether his workflow was broken.

It was working as designed. The scan-plugins GitHub Action, from anthropics/claude-plugins-community, is non-blocking by default: its findings appear as `::warning` annotations and in a step-summary table, and the job still passes. To turn the scan into a hard block, Tomás sets `fail-on-findings` to true. From then on a policy failure fails the job, and so does any entry that could not be reviewed.

```yaml
      - uses: anthropics/claude-plugins-community/.github/actions/scan-plugins@<PINNED-SHA>
        with:
          anthropic-api-key: ${{ secrets.ANTHROPIC_API_KEY }}
          fail-on-findings: "true"
```